A bowling-league scoring site throws native alert boxes whenever a score looks unusual. The developer's Python browser code closes them silently, and the agent on `claude-sonnet-5-6` never learns what they said.

With the SDK browser toolset class (beta, Python and TypeScript), a driver reports each native dialog it dismissed by adding an entry to `state_changes` in its state report:

```python
anthropic.tools.browser.BetaDialogDismissed(kind=..., message=...)
```

In TypeScript the entry is `{ type: "dialog_dismissed", kind, message }`.

The SDK passes these to Claude as text outside the `browser_state` block. The first three dismissed dialogs get a line apiece, and the rest are reduced to a count. If five alerts were closed, Claude reads three lines and a count of two others. A dialog's message isn't scrubbed of local paths, so a path in `message` reaches Claude.